**After swapping our agent's model to Claude Opus 5.6, the "now I'll check the next file" lines vanished from our transcript. Did our prompt break?**

Check the response format before rewriting the prompt. A model switch that makes between-tool notes stop appearing as text is one of the cases that progress updates address. On Claude Opus 5.6, a progress update is returned as a thinking block just ahead of its tool call, and that block has no text by default. A transcript built from text blocks alone won't show it.

To bring the notes back on the Messages API, set `thinking.display` to `"updates"`, send the `thinking-display-updates-2026-08-18` beta on each request (the setting is in beta), and render every thinking block that contains text. Keep rendering text blocks too, because a short remark can still arrive that way.